Which credential should a team pick when it needs to give a colleague the admin role through the Admin API? An admin of the Claude Console organization can sign in with the `ant` CLI and use the resulting access token, sending it from a listed address if IP allowlisting is on. A federation rule token is ruled out even with `org:admin`. An API key qualifies only under the exception for API keys, which an admin turns on, and personal or service account keys must additionally be linked to an admin account. The exception lets anyone who finds a leaked key perform these actions too.